A front-end developer spends the whole day in VS Code and keeps dropping to a terminal just to reconnect a tool server, and she can't easily find yesterday's Claude Code conversation. Claude Code 2.1.70 added three VS Code features that address this. A spark icon in the activity bar lists all Claude Code sessions, and each one opens as a full editor. Plans got a full markdown document view, where she can add comments to give feedback. And a native dialog for managing MCP servers, which give Claude extra tools, opens when she types `/mcp` in the chat panel. From that dialog she can enable or disable servers, reconnect them and manage OAuth authentication, all without switching to the terminal.